`anthropic.APIConnectionError` reports a network failure during a Claude API call made with the Anthropic Python SDK. The suggested reaction is to check the internet connection. It gets its own `except` clause, apart from `anthropic.APIStatusError`, which is the exception that carries `e.status_code` and `e.message`.

```python
try:
    response = client.messages.create(...)
except anthropic.APIStatusError as e:
    print(f"API error {e.status_code}: {e.message}")
except anthropic.APIConnectionError:
    print("Network error. Check internet connection.")
```